**Question: An oddly optimistic estimate for a database migration**

Claude Opus 5.6 gave me a tiny time estimate for a migration that my two engineers will carry out, and the plan had no waiting period between stages. How should I have asked?

**Answer:** Request a timeline explicitly and say who will do the work:

```text
Plan this migration and include a timeline. Two engineers on my team will do the work.
```

The API tells Claude Opus 5.6 its approximate writing speed, and the model bases rough time estimates on it. For a task you give it, the estimate usually assumes that the model does the work itself. Its plans might also leave out timelines and waiting periods, such as those of a rollout.